**Q: I'm reviewing a draft asset-comps report and want to flag missing citations. What kinds of statements must never go uncited?**

The asset-comps writing style guide in anthropics/life-sciences names seven categories under "ALWAYS cite (with inline link)":

- Quantitative data, such as patient numbers and efficacy metrics
- Clinical endpoints and results: response rates, mean changes, p-values
- Development status, meaning who is developing what and at what stage
- Publicly reported sales and market share
- Dates and timelines, such as approval years and trial completion estimates
- Patent numbers and expiry dates
- Safety data: adverse event rates, discontinuation rates, black box warnings

A statement in any of these categories that appears without a citation should be flagged in your review.